**Q: I track token usage per model in the TypeScript Agent SDK, but I only have one number for cache writes. Can I see how many went to the short-lived cache versus the longer one?**

Yes. Version 0.3.311 of the Claude Agent SDK for TypeScript added two fields to `ModelUsage` that split `cacheCreationInputTokens` by cache lifetime:

- `cacheCreationEphemeral5mInputTokens` covers the 5-minute lifetime.
- `cacheCreationEphemeral1hInputTokens` covers the 1-hour lifetime.

These fields are a breakdown of `cacheCreationInputTokens` and not extra usage. In a report, use either the combined figure or the two split figures, because adding all three would count the same cache-creation tokens twice. You need version 0.3.311 or later to read the split.